**Once I've connected Motherboard, can I ask Claude to close out a service ticket or fix a typo in an SOP for me?**

No. The Motherboard connector for Claude is strictly read-only. It has no ability to create, change or delete anything in your company's Motherboard workspace, and it also cannot take actions or post messages. Closing a ticket and editing a standard operating procedure (SOP) both count as changes, so neither is possible through this connector. What Claude can do with it is read and search: it can look up the ticket, read the SOP, search parts, equipment and assemblies, and read pages of service manuals to answer your questions.